# `HookJSONOutput` in the TypeScript Agent SDK

`HookJSONOutput` is the type of the value that a hook returns in the TypeScript Agent SDK (`@anthropic-ai/claude-agent-sdk`). It is a union of two members, `AsyncHookJSONOutput` and `SyncHookJSONOutput`. The asynchronous member requires `async: true` and accepts an optional numeric `asyncTimeout`. The synchronous member has optional fields that include `continue`, `decision`, `systemMessage` and `hookSpecificOutput`.

```typescript
type HookJSONOutput = AsyncHookJSONOutput | SyncHookJSONOutput;

type AsyncHookJSONOutput = {
  async: true;
  asyncTimeout?: number;
};
```